**Two kinds of id: container ids and file ids in Claude code execution (Go SDK)**

A Go program that uses code execution on the Claude Messages API handles two identifiers, and they travel to different places.

**The container id goes into the next request.** Passing it back reuses the container. Without Agent Skills, the id is sent through the `OfString` variant of the `Container` union. That is the form for keeping files available from one request to the next, and also for continuing a turn that ended in `pause_turn`:

```go
Container: anthropic.MessageCreateParamsContainerUnion{OfString: anthropic.String(containerID)},
```

Once skills are in use, the id moves. It becomes the `ID` of the `OfContainers` value, alongside the `Skills` that the earlier request loaded.

**A file id goes to the download call.** To get a local copy of what Claude wrote, append each `output.FileID` from the code execution result blocks to `var fileIDs []string`, then repeat four actions for every `id`:

1. Call `client.Files.Download` with the context, the id and an empty `anthropic.FileDownloadParams{}`.
2. Create the destination with `os.Create(id)`.
3. Run `io.Copy(out, file.Body)`.
4. Close `file.Body` and `out`.

```go
file, err := client.Files.Download(ctx, id, anthropic.FileDownloadParams{})
if err != nil {
    log.Fatal(err)
}
```

The variable `file` is an `*http.Response`, not a byte slice, which is why step 3 reads from its `Body`.

Consider a report job with no skills that generates a chart in one request and revises it in a second. It sends the container id through `OfString` on the second request, then passes each `FileID` from the result to `client.Files.Download`.